**Q: Am I right that the ap-processor skill in Anthropic's Small Business plugin needs my approval twice, once for the books and once for paying?**

You are right. Staging coded bills and proposing a payment are two separate approvals in that skill, and each has its own question.

The first is the coding gate, which covers entering bills as unpaid bills in the ledger. Its sample wording is: "Stage 19 bills totaling USD 41,208 as unpaid bills in QuickBooks?"

The second is the payment gate, which covers paying specific bills out of a named account on a given day. Its sample wording is: "Pay these 11 bills, USD 22,140 out of the operating account on Thursday?"

Answering yes to the first question does not answer the second.